`client.Beta.Bedrock` in Go and `client.beta().bedrock()` in Java lead to the agents, sessions and memory stores of Claude Managed Agents on Amazon Bedrock (beta). The C# and PHP paths contain no Bedrock segment.

```text
Go:    client.Beta.Bedrock.Agents
       client.Beta.Bedrock.Sessions
       client.Beta.Bedrock.MemoryStores
Java:  client.beta().bedrock().agents()
       client.beta().bedrock().sessions()
       client.beta().bedrock().memoryStores()
C#:    client.Beta.Agents
       client.Beta.Sessions
       client.Beta.MemoryStores
PHP:   $client->beta->agents
       $client->beta->sessions
       $client->beta->memoryStores
```

Each group of three lines lists the agent, session and memory store resource on that language's client.